`Tools = new BetaToolUnion[] { ... }` is the assignment that supplies tool definitions to a beta Claude API request in the Anthropic C# SDK. It sits in the `MessageCreateParams` passed to `client.Beta.Messages.Create` and is needed for tool features. The array's elements are beta tool objects. `BetaSomeTool` below stands in for the real beta tool class, and `...` for its fields.

```csharp
var response = await client.Beta.Messages.Create(new MessageCreateParams
{
    Model = "claude-opus-5-6",
    MaxTokens = 4096,
    Betas = ["<beta-flag>"],
    Messages = [ new BetaUserMessageParam { Content = "..." } ],
    Tools = new BetaToolUnion[] { new BetaSomeTool { ... } },
});
```